Deletion by you is what ends the retention of a session transcript in Claude Managed Agents (beta). Until that happens the transcript persists, since a session is a stateful resource. The session event stream's status for Zero Data Retention (ZDR) is "not eligible", and self-hosted Managed Agents under Legacy ZDR are the only case that falls outside it.